To work out why a minimum viable product (MVP) has stalled after three or more iteration cycles, a founder can ask Claude three things about their data. One is whether some segment responds differently from everyone else. Another is whether positioning or the product itself explains the gap between designed value and experienced value. The last is what would have to be true for the current product to reach genuine product-market fit, and whether the founder's observations make that scenario realistic. These questions make up the MVP-stage diagnostic in "The Founder's Playbook: Building an AI-Native Startup," a guide from Anthropic.